Roofing crews lose a day's work when rain arrives unannounced. A contractor's in-house developer wants a small agent that can check the weather in a city and nothing else: no shell, no files, no browsing.

A custom tool in Claude Managed Agents (beta, header `managed-agents-2026-04-01`) fits. It is an entry in `tools` with `"type": "custom"`, a `name`, a `description` and an `input_schema` that defines the arguments. With the Python SDK:

```python
agent = client.beta.agents.create(
    name="Weather Agent",
    model="claude-opus-5-6",
    tools=[
        {
            "type": "custom",
            "name": "get_weather",
            "description": "Get current weather for a location",
            "input_schema": {
                "type": "object",
                "properties": {
                    "location": {"type": "string", "description": "City name"},
                },
                "required": ["location"],
            },
        },
    ],
)
```

Because that entry is the only one in the list, the agent has one custom tool and no built-in tools. Claude requests `get_weather` calls, and the contractor's own code fetches the conditions and returns them to the session.